Oleksandr's MCP App, an interactive UI that an MCP server renders in Claude, builds travel itineraries. To be helpful, he made it save a copy the moment the itinerary finished loading. Early users were startled by a confirmation box that they hadn't asked for.

The fix is to change when the request is sent. Calling `app.downloadFile` makes Claude show the **Download file** dialog, so the app should send the request when the user clicks a control in the view, while the view is on screen. A view is one rendered instance of the app's UI in Claude. Tied to a click, the dialog is something the user expects. Oleksandr moves the call into the click handler of a "Save itinerary" button. The method needs `@modelcontextprotocol/ext-apps` 1.1.2 or later, and he shows the button only when `app.getHostCapabilities()?.downloadFile` is set.